Truncated downloads worry a developer whose Python service copies site photos from claude.ai chats into a landscaping company's job tracker. The file content response of the Claude Compliance API (Claude Enterprise only) provides a way to check.

The body is a chunked binary stream, and `Transfer-Encoding: chunked` is always set. `Content-MD5` holds the MD5 digest of the served bytes, base64-encoded per RFC 1864:

```python
import base64
import hashlib

def intact(body: bytes, content_md5: str) -> bool:
    digest = hashlib.md5(body).digest()
    return base64.b64encode(digest).decode() == content_md5
```

The file name arrives as `Content-Disposition: attachment; filename*=utf-8''<percent-encoded filename>`. This RFC 5987 extended form is used for every name, even plain ASCII ones. `Content-Type` gives the MIME type recorded for the stored content, and for a document stored as extracted text it can still name the original format.